**Q: I've wired up plenty of abort handling before, but is there a house pattern in the Anthropic TypeScript SDK for keeping those listeners from leaking?**

The CLAUDE.md in anthropics/anthropic-sdk-typescript lists "Leaking through abort listeners" as a common mistake and points to existing code as the model. `makeCleanup`, in `src/internal/request-signal.ts`, builds its listener in a separate function, as `_makeAbort` does.

When one controller has to be connected to another, the guide says to link the controllers with `linkAbort`. That call returns a cleanup function, and the second half of the rule is to call that function rather than discard it.